`claude plugin tag` is a Claude Code shell command that creates a git tag for a plugin release. Run it from the plugin's directory. The tag follows the pattern `{name}--v{version}`, with two hyphens before the `v`, so version 1.4.0 of a plugin named `deploy-helper` gets the tag `deploy-helper--v1.4.0`. With the `--push` flag, the command also sends the tag to the `origin` remote.

```bash
claude plugin tag --push
```